Microsoft Foundry, Amazon Bedrock, Claude Platform on AWS and Claude Models on Google Cloud (both Anthropic managed and Google managed) support the browser and computer toolsets from Anthropic's Python and TypeScript SDKs in beta, as does the Claude API. Code that targets one of these platforms creates that platform's SDK client instead of the client that calls the Claude API, such as `Anthropic()` in Python or `new Anthropic()` in TypeScript.